Scanned leases arrive sideways at a property management office most weeks, and the office administrator notices that each fix means the same small piece of code being written from scratch again.

The skill-creator guide, part of the plugin-dev plugin in anthropics/claude-plugins-official, has a place for such code. A skill, a package that extends Claude's capabilities, can include an optional `scripts/` directory holding executable code in Python, Bash or similar languages. The guide names two conditions for including a script: the same code is being rewritten repeatedly, or deterministic reliability is needed.

The administrator's case meets the first condition, and it matches the guide's own example, a script for PDF rotation tasks:

```
skill-name/
├── SKILL.md
└── scripts/
    └── rotate_pdf.py
```

With `scripts/rotate_pdf.py` stored in the skill, the rotation code is written once.